**What Risk detection troubleshooting offers for a check that didn't run**

Among the problems that Risk detection troubleshooting addresses is a check that didn't run on a self-hosted Claude Managed Agents server. During a check, the server sends each new or changed session, along with the agent's setup, to Claude and gets findings back. Checks happen daily, and the **Run check** button in the console on your server starts one immediately. Two limits are separate facts worth knowing: some servers can't run risk detection at all, and checks skip very large sessions.